**"Before Going Live" checklist for Zoom integrations**

"Before Going Live" is an eight-item checklist in the testing guide of the Zoom plugin, a partner-built Claude plugin in Anthropic's knowledge-work-plugins repository. It lists what to check before launching a Zoom integration:

1. Test OAuth flow end-to-end
2. Verify webhook signature validation
3. Test with multiple user types
4. Handle rate limiting gracefully
5. Test error scenarios
6. Verify recording download permissions
7. Test SDK on all target platforms
8. Load test with expected user volume